Only five blocks need fresh processing when a Claude conversation cached at block 10 grows to 15 blocks: the first ten are read from the prompt cache, blocks 11 through 15 are processed as new, and an entry is stored at block 15. This works because appended turns leave the history intact, letting the system search backward and reach the previous write. The pattern holds while each turn appends fewer than 20 blocks, and it needs only a `cache_control` breakpoint on each request's last block.